Step 0 of the subpoena-triage skill, in the litigation-legal plugin of Anthropic's claude-for-legal repository, is titled "Research the applicable rule" and comes before any analysis of the subpoena. Claude is told to research the forum's rule of civil procedure (FRCP 45 for federal, the state equivalent otherwise) and the subpoena type. It should identify place-of-compliance limits, objection deadlines, privilege-log requirements and who bears costs. Citations need pinpoint references, and currency must be verified because rules and local variants change.